Two outages of the alerting tools themselves are planned for in the fictional web shop's on-call policy. With Slack down, communication moves to the pager's own incident notes and the bridge line listed in the incident-response handbook. With the pager unreachable, the escalation group gets an @-mention in the channel; because such mentions do not get through Do Not Disturb, the coverage is only business-hours-grade, a limitation accepted knowingly. The example ONCALL.md in Anthropic's oncall-kit names these the out-of-band path and fallback alerting.